**The `container` field of a Claude Messages API response (beta)**

`container` is a field of the `BetaMessage` response from `POST /v1/messages`, typed as `BetaContainer` or null. It gives information about the container used in the request and is non-null if a container tool, such as code execution, was used. The object has three fields:

- `id`: the identifier of the container used in the request
- `expires_at`: a date-time string for when the container will expire
- `skills`: an array of the Skills loaded in the container, or null